At a news publisher, a developer finds that Anthropic access events tied to a message verify correctly, while events with no resource information fail. Her code fills the gap with `{"id":null,"parent":null,"type":null}`.

The Access Transparency transparency log, in beta for eligible customers on the Claude Compliance API, expects a plain `null` there. When a served event omits `actor` or `resource_details`, or serves it as `null`, the whole value is `null` in the leaf, the canonical form that gets hashed. Many access events carry no `resource_details`, so `"resource_details":null` is common.

When the event does carry these objects, each has exactly its defined keys, and `actor.email_address` and `resource_details.parent` are always `null`, even if absent from the served object. These fragments show the leaf form:

```
"actor":{"email_address":null,"type":"anthropic_actor"}
"resource_details":{"id":"msg_01HXAMPLE12345678","parent":null,"type":"message"}
```